Before an application can send Claude just the relevant parts of a document, two things have to be in place. Something must divide the documents into chunks ahead of time, and something must search those chunks to decide which ones count as "relevant" to a question. The preprocessing step and the search mechanism are the extra work that a developer on the Claude API takes on by choosing Retrieval Augmented Generation (RAG).